Two surprises can appear late in a Claude API conversation that used thinking early on. First, input charges may still include earlier reasoning after thinking has been switched off, because thinking blocks from prior turns can stay in the context. Second, a block may vanish when the developer changes models or modifies the history. When a block is dropped after such a switch or edit, the governing rules are those of preserved thinking.